**Briefing for quality owners: approving a customer pack from the root-cause-capa skill**

Anthropic's Claude for Manufacturing plugin, in the anthropics/claude-plugins-official repository on GitHub, contains the root-cause-capa skill. Its reference file redaction.md governs how an internal 8D, the report on a problem and its corrective actions, becomes a customer-facing pack. The two versions count as separate documents, and whatever differs between them must be visible and approved, never changed quietly.

**What the quality owner approves.** The item for approval is the redaction diff, the side-by-side record of changes, and not the redacted document. Reading a clean customer version tells a reviewer nothing about what was cut. The review guards against two opposite errors: sensitive material left in, and material the customer needed taken out.

**What should still be present.** The skill's position is that redaction is not summarisation. The customer version retains the violated requirement, the condition found along with its measurements, the affected quantity, the containment across locations that touch the customer, the root cause and its confidence, the corrective and preventive actions, and the dates.

**What should read the same.** The finding must not be softened. If the internal report says "the process was out of control from 08:20", a customer version saying "a process variation was observed" has made a different and untrue claim. The pass exists only to remove information that the customer should not have.

**What happens at the gate.** The quality owner's review and approval of the diff is Chain 2's closing approval gate, in the skill's terms, and nothing customer-facing leaves before it. The redacted pack is a draft in the customer's controlled template, handed to a person and not sent by the skill.